**Q: I worry about verification never finishing. If every fresh check turns up another old-versus-new difference, what stops the loop in the code-modernization plugin?**

A person deciding which inputs are in scope. That is the lesson the README of Anthropic's code-modernization plugin for Claude Code draws from its AWS CardDemo trial, in which five successive independent checks of a Java rewrite against the original COBOL program each found something the tests had missed, and the last one, using malformed records, ended NOT PROVEN.

The verify command, `modernize-verify`, now reads that scope from the intent you gave the front-door command, `/code-modernization:modernize`. That command asks what you want to do with your code and writes your answers to `INTENT.md`.